A taxi dispatcher's console turns garbled driver messages into one-line status updates. It ran on Claude Haiku 5.5 with reasoning switched off. On Claude Sonnet 5.6 it stayed too slow at `low` effort, and still too slow after a prompt asking the model to think less.

With both remedies exhausted, the fallback is Claude Sonnet 5.5, which can run with thinking off. The old setting doesn't carry over, though: Claude Sonnet 5.5 turns thinking off with `"between_tools"`, not `"disabled"`. The Python request becomes:

```python
client.messages.create(
    model="claude-sonnet-5-5",
    max_tokens=4096,
    thinking={"type": "between_tools"},
    output_config={"effort": "high"},
    messages=[{"role": "user", "content": "..."}],
)
```

The same substitution applies to developers arriving from Claude Sonnet 5, 4.6, 4.5 or 4, or from Claude Haiku 4.5. Keep this value paired with Claude Sonnet 5.5, because Claude Sonnet 5.6 rejects `"between_tools"` with a 400 error.